An idea for social media that is not yet ready to publish can be kept and developed afterward. Claude can save it to the user's Ideas board and make a post from it once the user decides the time has come. For keeping content in order, Claude can also work with tags and with templates that are reusable. The Ideas board sits in the user's Buffer account, and these abilities come with the Buffer plugin for Claude.